**Q: I avoid Ctrl+X in Claude Code's agent view because I assume it wipes the worktree along with any commits I haven't pushed. Is that what it does?**

Not since Claude Code 2.1.208, which changed Ctrl+X in agent view so that it never destroys unpushed commits. The same release made three related changes. Ctrl+X now deletes worktrees whose branch was renamed. When a worktree is kept, the session's row stays in agent view too. And when a worktree name is reused, it resets to the current base. Ctrl+X does still delete worktrees, then, but on 2.1.208 or later your unpushed commits are not destroyed by it.